Staff at a cruise line's head office use claude.ai every day, and the internal-tools developer is scoping a portal for the people who run it. The wish list covers team membership, adoption, spending, and a view of past activity and content.

Since the company has a Claude Enterprise organization, the kind meant for Claude apps, four administrative APIs line up with the list:

- The Admin API manages members and groups.
- The Analytics APIs report how people use Claude.
- The Usage and Cost Analytics API reports token usage and cost.
- The Compliance API reads activity records, and in Claude Enterprise it also reads chats and files.

The portal needs its credential first. An Enterprise Admin API key manages the organization through the APIs that its scopes cover. The Compliance API is turned on once for the parent organization and applies to every linked organization.